**Which settings file wins**

Arjun changed a Claude Code option in his home directory, yet inside his team's repository the old value still applies. The cause is the settings layers, the hierarchy Claude Code reads configuration from. From highest to lowest precedence:

1. Managed policy, enforced org-wide by IT or DevOps
2. Settings passed with the `--settings` flag
3. Local settings at `.claude/settings.local.json`
4. Project settings at `.claude/settings.json`
5. User settings at `~/.claude/settings.json`

Arjun edited the user layer, which ranks lowest, so the repository's project settings override it. Putting his value in `.claude/settings.local.json` places it above the project file, though still below `--settings` and managed policy.

Lists mostly behave differently. Most lists, such as `permissions.allow`, merge across files, so entries from Arjun's user file and the project file are combined.